**Roughly 70 million labor hours, scattered AI pilots**

Roughly 70 million labor hours a year go into frontline operations like overnight shelf restocking, retail merchandising routes and in-store product demos at one North American retail services provider. Going into 2026, nobody centrally owned its AI experiments. Most teams were trying things on their own, although one demo business unit had already automated 90% of the scheduling for its thousands of daily shifts. Anthropic's Claude case study describes this as the starting point for Advantage Solutions.